**MCP Server Dev only deals with remote servers, right? Mine needs to reach the user's own machine.**

No, remote servers are just one of three kinds that the MCP Server Dev plugin for Claude covers. The first kind is the remote streamable-HTTP server. The second is the interactive MCP app, an MCP (Model Context Protocol) server with embedded UI widgets. The third is the MCPB bundle, meant for local machine access, which matches your case. For that third kind, the plugin's `build-mcpb` skill packages a local stdio server and its runtime into an installable bundle.